Someone working in TestDino might ask to "create a manual test case," "update preconditions or steps," "list manual cases in a suite," or "create a new manual test suite." Those four requests are the examples given under the heading "Good requests for this skill" in testdino-manual-tests, the skill that the TestDino plugin in anthropics/claude-plugins-community provides for manual QA cases and suites.